Imagine a nightly job that sends Claude requests through batch processing and then retries the refusals on another model. None of those refusals will include a credit token, and a token obtained elsewhere can't be redeemed inside a batch. A second restriction affects hand-written retries outside batches: `fallbacks` can't be set on a request that also sends `fallback_credit_token`. These are the two stated conflicts of fallback credit, the Messages API beta enabled with `fallback-credit-2026-07-01`.